Assistant prefill, where a request supplies the opening of the assistant's reply for the model to continue, returns a 400 on Claude Haiku 5.5. Sampling parameters set to non-default values get the same error. API version `2026-10-21` is stricter still and rejects a sampling parameter whatever its value, including the default. Code written for Claude Haiku 4.5 that relies on either feature breaks when it is pointed at Claude Haiku 5.5.